An airline's maintenance division licenses a tool that sorts technician notes into preset categories using Claude. It wants its own team to hold the safety data and review whatever monitoring turns up. The tool's developer has never vetted a client, since users can't write free-form prompts, and expects to simply point traffic at the airline's storage.

Enterprise Frontier Safeguards (EFS), in beta for customer traffic on select models, supports a customer-held bucket and key, but it adds a condition. Whenever the customer holds them, that customer must be eligible for EFS, and it makes no difference whether the offering is promptable (open-ended prompts with open-ended output) or not.

Order matters. The developer first onboards the airline as far as Anthropic's approval of its user profile, the API record that identifies its requests. Only then does the developer set up the airline's bucket and key.